`memory_id` is an optional String argument of the Anthropic Terraform provider's `anthropic_beta_bedrock_memory` data source. It names the memory to retrieve, using an ID of the form `mem_...`, and the data source also exposes that ID as the read-only attribute `id`. Retrieving, updating or deleting a memory (a text document inside a memory store) is done by passing this ID. A change to the memory's path leaves the ID unchanged.

```hcl
data "anthropic_beta_bedrock_memory" "example" {
  memory_store_id = "memstore_..."
  memory_id       = "mem_..."
}
```